**Q: I figured Claude Managed Agents was Opus and Sonnet only. Could I use Haiku instead? What about Fable or Mythos?**

All three families are supported in Claude Managed Agents, which is in beta. For Haiku, the supported models are `claude-haiku-5-5` and `claude-haiku-4-5-20251001`. Fable has three: `claude-fable-5-2`, `claude-fable-5-1` and `claude-fable-5`. Mythos has four: `claude-mythos-5-2`, `claude-mythos-5-1`, `claude-mythos-5` and `claude-mythos-preview`. You choose the model when you create the agent, the reusable definition that also holds the system prompt, tools, MCP servers and skills, and sessions then reference that agent by its ID.